Keyword volume, cost per click (CPC), difficulty, first-party performance and forecast methodology can be reconciled without mixing incompatible definitions by one skill in a Claude marketplace plugin. The plugin is Keyword Research Skills from Automations.app, and its listing assigns this reconciliation work to the skill called `keyword-metrics-methodology`.